**Seeing the plan before the work begins**

A museum's developer asks an agent to rewrite the labels for an entire collection. He expects a confirmation prompt so that a curator can look at the approach, but many agents are already at work by the time he looks.

This is how dynamic workflows behave in Claude Managed Agents (beta). A workflow is a program that the agent writes to run many agents, and no approval step comes before a run of it starts. The agent starts the run in the same turn that it writes the workflow. To review a plan first, he has to ask for that in words: tell the agent to describe the run and wait for approval. An instruction might read, "Describe the run you plan for the labels, and wait for my approval before you start it."